**Q: I've already handled web search blocks from Claude's Messages API. Can I reuse my array-or-error check for web fetch?**

Not as is, because web fetch has no array form. In a beta Messages API response (`POST /v1/messages`), the web fetch tool's outcome arrives as a `web_fetch_tool_result` content block. Its `content` is one object in both cases: a `web_fetch_result` block, or a `web_fetch_tool_result_error` block that carries an `error_code`. Tell them apart by `type`, as in this Python over parsed JSON:

```python
content = block["content"]
if content["type"] == "web_fetch_tool_result_error":
    print(content["error_code"])
else:  # "web_fetch_result"
    print(content["url"])
```

The outer fields do match the search block: a `tool_use_id` string and an optional `caller`.